**Is it safe to strip empty thinking blocks before sending tool results?**

*My agent loop on the Messages API tidies each assistant message before I send tool results back. Claude Opus 5.6 gives me `thinking` blocks with nothing in them, and I figured those were junk I could filter out.*

Leave them in. When you return tool results to Claude Opus 5.6 (`claude-opus-5-6`), the assistant message has to go back just as you received it, and that includes the empty blocks. Empty `thinking` blocks are normal on this model, because their text is hidden by default.

The API returns a 400 error if thinking blocks were edited, put in a different order, or partly dropped. Remove the tidying step for these messages and echo the assistant content unchanged.